**Q: My report flagged a developer who's nearly out of room on her Claude Enterprise spend limit. What can I actually do before she gets cut off?**

You have three options, and acting early keeps her from being blocked:

1. Raise her cap with the Spend Limits API's `POST /v1/organizations/spend_limits`, which sets a per-user override.
2. Approve her pending increase request, if she has one, supplying the new amount yourself.
3. Contact her directly.

The first option in Python, setting $750 for a USD limit:

```python
client = anthropic.Anthropic()

spend_limit = client.beta.organization.spend_limits.set(
    scope={"type": "user", "user_id": "user_01AbCdEfGh"}, amount="75000"
)
```

Raising the cap and approving a request both need an Enterprise Admin API key with `write:spend_limits`.